**`PluginMarketplaceValidationReport`**

`PluginMarketplaceValidationReport` is the object returned by Validate Plugin Marketplace Repository, the Plugins API endpoint with which Claude Enterprise organizations check whether a marketplace in a public GitHub repository would synchronize into claude.ai. It holds the outcome of the validation. Because it is a report and not a stored object, nothing in it can be retrieved afterwards. The call also records nothing on the Compliance API activity feed.